**Q: I asked Claude Opus 5.6 to plan a staged feature rollout. The steps were good, but there were no dates and no waiting time between stages. Did I prompt it badly?**

You ran into a default behavior. The API tells Claude Opus 5.6 its approximate writing speed, and the model bases rough time estimates on that. When you hand it a task, its estimate usually assumes that the model is the one doing the work. Its plans might also skip timelines and waiting periods, and rollouts are one such case.

Request the timeline explicitly and name who does the work:

```text
Add a timeline to this rollout plan, including the waiting
periods between stages. Two of our engineers will do the work.
```